**Picking up an earlier Claude Code conversation from a script**

A script that calls Claude Code in print mode, `claude -p`, may need a new prompt to join a conversation that already happened. Which flag to use depends on which conversation you mean. If it is simply the latest one, add `--continue`. If it is a particular conversation that you can identify by its session ID, pass that ID to `--resume` instead.